Sampling colors from a screenshot gave a board-game launcher's developer slightly different values each time, and the screenshot showed nothing about what happens under the mouse pointer. The launcher is a desktop app with light and dark themes, and it draws its own "Sign in with Claude" button.

Claude Platform OAuth, a Beta Service that can change and might not be suitable for production, specifies the Claude button's colors exactly:

| Part | Light button | Dark button |
| --- | --- | --- |
| Background | `#FFFFFF` | `#141413` |
| Text | `#141413` | `#FAF9F5` |
| Background on hover | `#F5F4ED` | `#262624` |

The value `#141413` serves twice: it is the light button's text and the dark button's background. A button built without HTML takes these same colors, and developers may not change them.